`updateVirtualBackgroundImage()` is the media stream method that sets a virtual background in the Zoom Video SDK for Web. Its argument decides the effect: the string `'blur'` blurs the background, an image URL applies a custom picture, and `undefined` removes the virtual background. The Zoom plugin's video-sdk/web skill says to always check support first with `isSupportVirtualBackground()`.

```javascript
const stream = client.getMediaStream();

// Always check support first
if (stream.isSupportVirtualBackground()) {
  // Blur background
  await stream.updateVirtualBackgroundImage('blur');
  
  // Custom image background
  await stream.updateVirtualBackgroundImage('https://example.com/bg.jpg');
  
  // Remove virtual background
  await stream.updateVirtualBackgroundImage(undefined);
}
```